The Decision Tree Map is the output of the Decision Tree Navigation skill in Anthropic's bio-research plugin (GitHub repository anthropics/knowledge-work-plugins). It has four components: a visual map of the project's decision points, an update frequency schedule, criteria for each branch point where the project could take another path, and a protocol for getting unstuck.